**Q: New to Claude here. Since I send the whole history on every call, can't I freely rewrite old messages between calls?**

Not safely on a model with preserved thinking, such as Claude Fable 5.2 or Claude Haiku 5.5. Claude's earlier thinking was produced after specific content. If `system`, `tools` or an earlier message now differs from what you sent before, the thinking that follows the edit can become invalid. The request then fails the prefix check, which tests whether the content ahead of that thinking still matches, and the Claude API can return a 400 error.

Handle the history as append-only. When instructions, tools or other context need updating, leave what you already sent alone and put the update at the end of the conversation. On later requests that update is part of the history, so it stays where you put it.